Plant geneticist Wen looked over an AI tool's terms once, long ago, and has since signed up for two more tools without reading anything. The Claude Academy course AI Fluency for Scientists (beta) recommends a different routine: read the privacy policy of any AI tool you plan to share data with, and read it again from time to time, because policies change. Wen can have an AI help with the reading. For Claude, he starts a new chat at claude.ai, supplies https://www.anthropic.com/legal/privacy, asks for short answers that cite the policy's language, and checks each quote himself. On a Team or Enterprise plan, he would instead supply the agreement that his administrator says applies.